Creating a brand-new workspace and filling it with Managed Agents resources in one Terraform run doesn't work on the Claude API. The obstacle is ordering. Anthropic's Terraform provider signs in first and only then builds a plan, and the workspace it works in comes from the credential it signed in with. When planning begins, the workspace for the default provider block's Managed Agents resources must already be there, which rules out creating it in that same `terraform apply`.